Voice commands drive a hands-free console in a dental lab, where technicians say "next" or "go back" to browse Claude Managed Agents (beta) sessions. "Next" works through the Anthropic TypeScript SDK's auto-paginating iterator over `client.beta.sessions.list()`. For "go back", the developer can't find a way to reverse that iterator.

There is none, because SDK auto-pagination is forward-only. The session list does support moving backward by hand: each `GET /v1/sessions` response carries `prev_page`, the cursor for the previous page. The console reads it and passes it as `page` in a new request:

```
GET /v1/sessions?page=<prev_page value>
```

On the first page `prev_page` is `null`, so "go back" has nowhere to lead. This works for sessions alone, as no other Managed Agents endpoint currently supports backward pagination.